**The words "platform" and "end customer" keep coming up around Enterprise Frontier Safeguards on Amazon Bedrock. Isn't Amazon the platform here?**

No. In Enterprise Frontier Safeguards (EFS) terms, the platform is a company that serves Claude to its own customers through Amazon Bedrock, and those customers are the end customers. If your product calls Claude through Bedrock on behalf of the businesses that you sell to, you are the platform and each of those businesses is an end customer.

EFS itself keeps retained prompts and responses in storage that the customer controls. The platform setup on Bedrock applies only to the models that EFS covers, so check that the Claude model you serve is one of them.